`client.beta.messages.thread(...)` creates a message thread, a beta feature of the Anthropic Python SDK. A thread keeps the conversation on the server, which means each request carries only the new messages rather than the full history. The method takes what `create()` takes, and nothing is sent until the first turn.

```python
from anthropic import Anthropic

client = Anthropic()

thread = client.beta.messages.thread(
    model="claude-sonnet-5-6",
    max_tokens=1024,
    system="You are a support agent for Acme.",
)  # no request has been sent yet
```